**Timeline of a design-space-explore run**

Claude for Manufacturing is an Anthropic plugin, published as a reference implementation that is not actively maintained. Its design-space-explore skill directs Claude through the following stages when producing CAD variants of a base model.

**Before anything runs.** Claude presents the plan: every parameter and its range, the step or sampling strategy with the reason behind it, and the total number of variants as an explicit figure. The strategy can be a fixed step, a set of named values or a sampling method. Generation waits for the engineer's confirmation.

**For each variant in turn.** Confirmed parameter sets are applied one at a time, in the order laid down in `adapt-prior-model.md`. The base is opened read-only and saved as the variant's new document or named configuration. The parameters are then applied, the result is verified, and Claude confirms that the base did not move.

**When a rebuild fails.** The variant is recorded as `status: regeneration_failed` and the batch carries on. Its `status_detail` names the feature that failed and the reason, where the tool reports them, as in the skill's example: "Rib fillets self-intersect at 5.0mm wall thickness with 4 ribs; feature Fillet3 failed to rebuild." A vague note such as "failed to regenerate" is barely better than no row, because it gives no way to tell a design that doesn't work at that extreme from an artifact of how the model was built.

**While the batch is running.** Applying and verifying a parameter set is not instant, and even a few dozen variants can take minutes. Claude is told to report progress as it happens instead of staying silent until the end. Without those reports, a stalled connection looks identical from the outside to one that is slow but working.